An incident-response assistant has one messy step: it reads through a large volume of server logs to find when errors began. After that it needs only the finding, yet all the raw log text stays in the context of the main Claude API conversation.

A single self-contained step with bulky intermediates is a fit for a subagent, a separate agent that takes on that step so the intermediate material stays out of the main context. The subagent can optionally run on a cheaper model.

Check one thing before delegating: whether the deciding model needs the intermediate context to judge well. If the main model has to see the log lines themselves to choose a remedy, keep the step where it is. Otherwise delegate, then compare pass rate and cost per task on the eval.